One thousand entries is the ceiling to plan around when an organization has many offices, servers and CI systems to admit. An entry need not be a lone address: a CIDR range such as `203.0.113.0/24` is a single entry as well. The 1,000-entry cap belongs to the IP allowlist (beta), which Claude Platform organizations edit in the Claude Console and Claude Enterprise organizations edit in claude.ai.